On-call engineer Dmitri inherits a rack of hosts that run his company's Claude Code cloud tasks. To troubleshoot them, he wants to know what happens between a developer's choice of the company's destination and code appearing on a host.

In a Claude Code self-hosted environment (public beta for Team and Enterprise, off by default), the sequence after a developer picks the environment is:

1. Anthropic's control plane places the session on that environment's queue.
2. A runner, the program on Dmitri's hosts that executes sessions, claims the session.
3. The runner clones the repository the developer chose.
4. The runner starts a Claude Code process on the host to run the session.

For the clone, the runner authenticates to the git host with credentials the organization configures, so git access on those hosts is something Dmitri's team sets up.